Italian law, EU law and, for financial-market regulation, Luxembourg are the areas described as covered in depth. France, the UK, the US, San Marino, Hong Kong and Singapore are among the further jurisdictions for which legislation and regulatory sources are available. This account of coverage comes from the Claude marketplace listing of the legal research plugin Aptus.AI - NextOS.